The setting `speed: "fast"` follows a one-way rule in fallback credit, the Claude Platform beta that lets a retry redeem the token returned with a refusal. A retry may remove it. A retry may not add it when the refused request went without it. Leaving it in place is allowed only if the fallback model has fast mode, so for any other fallback model the retry has to drop it.